**If I rotate the signing secret on one of our organization's Claude webhook endpoints, the old one dies right away, correct? I want to plan the cutover.**

Correct. In the Claude beta API, regenerating the signing secret of an organization webhook endpoint replaces it, and the old secret stops working immediately. The call is:

```
POST /v1/organizations/webhooks/{webhook_endpoint_id}/regenerate_signing_secret
```

Plan for a second constraint as well: the new secret is returned only in the response to this request. Capture it from that response when it arrives, because no other response includes it, and be ready to switch over to it at once since the previous value no longer works.